Take a reviewer agent that already delegates to helpers of its own, and add it to an engineering lead's roster in Claude Managed Agents (beta). Saving the lead fails with a validation error, on create and on update alike, and the two tiers are never quietly merged into one. The cause is the reviewer's `multiagent` setting, in either its `multiagent_20261001` form or its older `coordinator` form. Only agents without that setting can be rostered, because delegation is limited to one level.